Three analysts in a fisheries research office tell their manager, Tomás, that they cannot use Claude. Tomás is the owner of their organization in Claude for Government, and his first instinct is to ask each analyst for screenshots. Two pages in the web portal's admin view, the view where owners manage their organization, give him a place to start without that round of email.

**Readiness**, found under **Settings**, reports what is blocking members from using Claude, so he opens it first. **Users**, found under **People**, lists every member along with that member's role and seat tier. There he can look up the three analysts and see which role and seat tier each one holds.